The `seo-ai-visibility` skill's catalog refresh, part of Anthropic's Small Business plugin, includes the rule "Stop on the first surprise." A surprise means that a write errors or that a field comes back different from what was sent. In either case Claude is to stop the run and report, not continue through the remaining batches of product changes. The skill also has Claude report on every batch, listing what was applied, skipped and failed, with product names.